A deputy general counsel uploads his registered agent's report and worries that small spelling differences will leave some subsidiaries un-updated without his noticing. With `--update --from-report`, the entity-compliance skill in the corporate-legal plugin (anthropics/claude-for-legal) has Claude match report entities to tracker entities by name and flag near-matches for confirmation. Its example is "Acme Holdings LLC" vs. "Acme Holdings, LLC", which differ only by a comma and are probably the same entity. After processing, Claude reports:

```
Updated [N] entities from report.

Matched: [N]
Unmatched (in report, not in tracker): [list — may need to add to entity table]
Not in report (in tracker, no update): [list — status unchanged]
```

Entities found only in the report may need adding to the entity table. Entities found only in the tracker get no update, and their status stays unchanged.